Picking a model tier and an effort level by eval does not finish the job of making a Claude app cheaper. The prompt still has to be tuned with that model held fixed. A single cheaper model-and-effort pairing then gets retested, since the new prompt may have rescued it. Last, the whole configuration is measured once more against criteria written down beforehand. In the cost-reduction search these are the prompt hillclimb (Step 3), the down-left re-probe (Step 4) and the registered joint confirm (Step 5), always in that sequence.